**Decision guide: which skill in Task Manager for GoHighLevel fits the request**

Task Manager for GoHighLevel, a Claude marketplace plugin for handling GoHighLevel tasks from the chat, comes with seven skills: plan-my-day, find-tasks, add-tasks, complete-tasks, move-tasks, project-boards and more-gohighlevel-tools. The questions below sort out four of them.

**Is the request about what to work on?** Questions such as what to do today or what is on one's list go to plan-my-day. The result is a daily or weekly plan drawn from overdue, current-day and later tasks, sensibly ordered, with each task's customer attached.

**Does an existing task need a different date, owner or text?** That is the job of move-tasks, for a single task or many. Shifting everything overdue to Monday is one example, and handing over a colleague's tasks is another. Old and new values are displayed first, and the change follows approval.

**Does it concern GoHighLevel Project Management?** Then project-boards applies. It displays spaces, lists and columns, and after approval it adds project tasks, moves them to another column or list, assigns them and comments on them. Boards are covered only when Project Management is on in the user's GoHighLevel location.

**Is it about something other than tasks?** The more-gohighlevel-tools skill reads or changes any other part of GoHighLevel, and it can show everything MakeBox is able to do there. Its description gives the rule this way: "Use when no other installed skill fits, always before the first tool call".